**Risk register: client for a Claude Managed Agents session with async tools**

Async tools (part of the Claude Managed Agents beta) let an agent make tool calls from short scripts that it writes and carry on while those calls run. A client for such a session has four failure cases to cover.

| Risk | How it shows up | Mitigation |
| --- | --- | --- |
| A tool result fails to send | Network error, 429 or 5xx status | Send the result again |
| The event stream ends early | A dropped connection, or an ending with no error | Durable records, then reconnect |
| A model refusal or an error | The agent stops, yet the session can stay `running` | Don't read `running` as progress |
| The server closes a call | The client's result is ignored | Watch for the server's error result |

*Failed send.* Resending is safe. A call goes on waiting until it has a result, and if the first attempt did get through, the second result has no effect on the call. Giving up is what causes harm, since the call is left waiting.

*Early end of stream.* The server can end a stream after several minutes with no event, and it reports no error when it does. The client therefore writes two records to storage that survives the client itself: the call's ID before the call starts, and the call's result before it is sent. With those in place, it reconnects to the session.

*Refusal or error.* The agent's scripts can remain open after the agent stops, and open scripts can hold the session in `running`.

*Closed call.* This can happen at an interrupt, while the client's code is still running the tool.